# Decision guide: giving Claude apps gateway a private hostname on Google Cloud

The `/login` endpoint of Claude apps gateway applies a private-network check that rejects public addresses. A Cloud Run service's `*.run.app` URL resolves to a public address by default, so developers need a hostname that resolves privately. The Google Cloud example (not a supported production deployment) offers two Cloud Run topologies, and Cloud Run builds neither for you.

**Choose an internal Application Load Balancer** if you can provision one in front of the service with an internal DNS name and certificate. Put that hostname in `listen.public_url` in `gateway.yaml`. Keep ingress at `internal`, which admits this kind of load balancer. There is no reason to move to `internal-and-cloud-load-balancing`: its only addition is external Application Load Balancers, whose public addresses fail the `/login` check.

**Choose internal-only ingress with no load balancer** only if your network team already operates all three of these:

- a Private Service Connect endpoint for Google APIs
- a Cloud DNS private zone that resolves `*.run.app` to that endpoint
- on-premises routing to the endpoint

Here `listen.public_url` stays the `*.run.app` URL.

The choice also determines `listen.trusted_proxies`, the peers whose `X-Forwarded-For` header the gateway honors. The table includes the GKE alternative:

| Front end | `trusted_proxies` entries |
| - | - |
| Cloud Run, no load balancer | `169.254.0.0/16` |
| Internal Application Load Balancer before Cloud Run | `169.254.0.0/16`, proxy-only subnet CIDR, load balancer IP address |
| GKE internal Ingress, class `gce-internal` | proxy-only subnet CIDR, Ingress IP address |

Sign-in can be verified only after the gateway serves on a private hostname. Before that point, the Cloud Run logs show whether the container booted.